**The OAuth access token is only for the MCP server**

The OAuth access token, the temporary secret identifying one person that Claude sends with each request, is meant only for the MCP server that receives it. The MCP specification forbids passing it on to another API. When the server's tools call some other API, the server uses a separate secret. For example, when room booking tools call a company's booking system, the MCP server authenticates with its own API key for that system.